Stopping Claude from publishing artifacts in Claude Code is done by turning artifacts off for the organization, not through the MCP lists. The denylist leaves a gap, since the built-in `Artifact` tool may still let Claude publish after the MCP server is denied. Leaving the server off the allowlist is no barrier either: from Claude Code v2.1.337 onward it can load with no `allowedMcpServers` entry. The server in question is `claude-artifacts`.